**400 on the very first request. All entries in `tools` have `defer_loading: true`. Related?**

Quite possibly. `defer_loading: true` marks a tool as deferred, which suits a tool that may not be ready yet, but deferring every tool in a Claude API request can get a 400. If the conversation may ever use tools, declare at least one non-deferred tool from the first request.

Do this at the start instead of patching it in later. On models with preserved thinking, such as Claude Fable 5.2 and Claude Haiku 5.5, each `thinking` block is checked against the set of `tools` that produced it, and a regular tool must never be appended mid-conversation. Only deferred tools can be added afterwards.